**Q: Two things I need from the TypeScript Bedrock SDK: middleware on the client, and my client's logger getting handed to the AWS credentials lookup. What versions?**

Both landed in June 2026, in separate releases of Anthropic's `@anthropic-ai/bedrock-sdk`. Client middleware support was added in version 0.30.0 on 2026-06-05. Passing the client logger to the AWS credential provider chain began in version 0.32.0 on 2026-06-30. Since you want both, 0.32.0 is the later of the two releases and the one to aim for at minimum. Version 0.30.0 brought middleware but came out before the logger change.